**Exercise: sort seven Claude platforms by OpenTelemetry support**

OpenTelemetry is a vendor-neutral standard for tracing requests, and seven Claude platforms support it. Sort them into groups whose members have the same traceable APIs. The two APIs to consider are the Messages API and Managed Agents, which runs agent sessions.

- Amazon Bedrock
- Amazon Bedrock (bedrock-runtime)
- Claude API
- Claude Models on Google Cloud (Anthropic managed)
- Claude Models on Google Cloud (Google managed)
- Claude Platform on AWS
- Microsoft Foundry

**First attempt: sort by the Messages API.** This yields one pile. All seven platforms support OpenTelemetry for Messages API requests, on any model.

**Second attempt: sort by cloud vendor.** This fails, because one vendor's offerings can differ. Claude Models on Google Cloud (Anthropic managed) belongs with the Claude API and includes Managed Agents. Claude Models on Google Cloud (Google managed) belongs with Amazon Bedrock and Microsoft Foundry, and its entry covers the Messages API only.

**Third attempt: sort by Managed Agents.** This gives the correct two groups.

*Messages API and Managed Agents, all models:* the Claude API, Claude Platform on AWS, and Claude Models on Google Cloud (Anthropic managed).

*Messages API only, all models:* Microsoft Foundry, Claude Models on Google Cloud (Google managed), Amazon Bedrock, and Amazon Bedrock (bedrock-runtime). No other API has an OpenTelemetry entry on these four.

**Follow-up question.** A team moves from Amazon Bedrock (bedrock-runtime) to Amazon Bedrock. Does its set of traceable APIs change?

**Answer.** It does not. Both offerings sit in the second group, each with the Messages API available on all models and no Managed Agents entry.